The owner of a small furniture shop advertises on four platforms and spends part of every morning logging in to each one to check and adjust campaigns. She wonders whether she could handle all of that by typing requests into a conversation.

Opus Growth, a plugin listed in the Claude marketplace, is described as a way to manage ad accounts by chatting with AI. Its listing names nine advertising platforms: Google Ads, Meta Ads, Microsoft Advertising, TikTok Ads, LinkedIn Ads, ChatGPT Ads, Apple Ads, Snapchat Ads and Reddit Ads. If her four platforms are among those nine, she can work with them through chat. The marketplace page for Opus Growth has an "Add to Claude" button for adding the plugin.